After an application runs a tool that Claude requested, Claude needs the output before it can answer. The follow-up Claude API request repeats the same `tools` and extends the conversation by two messages. In this Python SDK code, `response` is Claude's earlier reply and `tool_use` is the call block from it:

```python
weather = "15 degrees Celsius, partly cloudy"
messages.append({"role": "assistant", "content": response.content})
messages.append({
    "role": "user",
    "content": [{"type": "tool_result", "tool_use_id": tool_use.id, "content": weather}],
})
followup = client.messages.create(
    model="claude-opus-5-6", max_tokens=1024, tools=tools, messages=messages
)
print(next(block for block in followup.content if block.type == "text").text)
```

The answer is read from a `text` block. The block that delivered the output is the `tool_result`.